**Anthropic PHP SDK 0.5.0: Structured Outputs**

Version 0.5.0 of the Anthropic PHP SDK (`anthropic-sdk-php`) was released on 2026-01-30 with support for Structured Outputs in the Messages API. It also changed where the message format is sent, moving it into `output_config` rather than `output_format`. The SDK's first support for the feature was earlier: version 0.4.0 (2025-11-24) added the structured outputs beta.